**Tracing one request through a self-delegating session**

Consider a `claude-opus-5-6` coordinator in Claude Managed Agents (beta), an agent that delegates work within a session. It was defined with the Python SDK's `client.beta.agents.create`, which is where its `model`, `system`, `tools` and `multiagent` settings live. Its roster holds only `{"type": "self"}`, and its prompt reads:

> You are a research assistant. When a request splits into independent sub-questions, delegate each to a copy of yourself, one self-contained task per copy, then verify and combine their reports. When a request needs dozens of sources read, start a workflow run that reads them in parallel and combines the findings.

**Session start.** The environment, async tools and budget arrive in a separate call, where `agent` and `env` already exist:

```python
session = client.beta.sessions.create(
    agent=agent.id, environment_id=env.id, async_tools={"type": "enabled"},
    budget={"type": "limit", "max_list_cost": {"amount": "2500", "currency": "USD"}},
)
```

`amount` is in cents, so this session is capped at $25.00, workflow runs included. "500" would set $5.

**Delegation.** A user asks how four cities price bike-share memberships. The request splits into four sub-questions, which the prompt says to hand out one per copy. The coordinator decides whether to use its delegation tools.

**Inside a copy.** Each copy works in its own thread with the coordinator's model, system prompt and tools. It cannot delegate further, even though it shares a prompt that mentions delegating.

**Return.** Only the reports come back, and the coordinator verifies and combines them.

**What the trace shows.** The copies' work was mostly searching, reading and extracting: heavy on input tokens, light on hard reasoning. A small worker model should take over that bulk reading, leaving the large model's tokens for planning, checking and synthesis.